Playground, found in the Claude Console at platform.claude.com/playground, lets a person add images directly to any **User** message block. claude.ai offers a second code-free way to use Claude vision, the capability for giving Claude images: upload the image as one would a file, or drag and drop it into the chat window. An API request is the third route, and neither of these two requires writing one.